Claude Duet, Anthropic's proactive work agent, has a browser that users can watch, take over at any time, and hand back after a step like signing or paying for something. When the research preview first opened, users couldn't see it navigating, so a task like signing in may have stalled. In eligible countries, Claude Duet can sign in with logins saved in 1Password. Its browser and secure form are designed not to see credentials. Anthropic said in December 2026 that it planned to add a built-in password manager soon.